`claude-haiku-4-5` is an example of a model ID on Claude Platform on AWS: a plain name without an `anthropic.` prefix. Amazon Bedrock writes the ID differently in each integration. On `bedrock-mantle` it is `anthropic.claude-haiku-4-5`. On `bedrock-runtime` it is `anthropic.claude-haiku-4-5-20251001-v1:0`, used with a `us.` or `global.` inference profile prefix.